**A common ordering mistake in Zoom Windows Meeting SDK code**

Fetching meeting controllers (the SDK objects for audio, video and chat) before the app has joined the meeting is a common mistake, says the Windows Meeting SDK authentication guide in the partner-built Zoom plugin for Claude. The remedy it gives is to always hold off until one particular status callback fires. In the guide's example, even a successful return from `Join()` is followed by a message that the app is still waiting. The status to wait for is `MEETING_STATUS_INMEETING`.

```cpp
err = g_meetingService->Join(joinParam);
if (err != SDKERR_SUCCESS) {
    std::cerr << "ERROR: Join failed: " << err << std::endl;
    return false;
}

std::cout << "Join() called, waiting for MEETING_STATUS_INMEETING..." << std::endl;
```